**Setting up a first delegated task**

Tomás coordinates events for a trade association. His venue quotes sit in a folder on his laptop, other details live in apps he uses daily, and he wants Claude to turn everything into a comparison. He isn't sure what to set up before typing his request.

In Claude Cowork, delegation begins with four actions. He opens Claude. He chooses where the context for the task lives: a folder on his computer if he is in the desktop app, and otherwise a project. He turns on any connectors that hold context relevant to the task. Then he writes the prompt.

Because Tomás uses the desktop app, he picks the folder of venue quotes. A colleague who isn't in the desktop app would choose a project as the home for the same context.